Writing your own worker that calls the Environments Work endpoints is what Claude Models on Google Cloud (Anthropic managed) requires for agents with self-hosted sandboxes. The other two platforms that offer this Claude Managed Agents feature are Claude Platform on AWS and the Claude API. Availability is beta on all three, and the beta header for it is `managed-agents-2026-04-01`.